A controller set his new rule to start after a locked accounting period and expected the review either to complain about that or to recheck his date order and cutoff setting. It did neither.

The tres-rollup-review skill in the TRES Finance plugin for Claude Code has no separate config-validation check. The TRES Finance mutation that creates a rollup rule already enforces date order, an identifier on the wrong direction, mutually exclusive prefixes and a bad `cutoffTime`, and it returns those problems as blocking `validationIssues`. The skill tells Claude not to re-validate them. As for the start date, the skill treats one set to clear a locked period as a good use rather than a flag, with the end date left open.